A campground reservation business has grown three codebases: a PHP storefront, a Go availability service and a Rust pricing worker. Each one calls Claude, and the single developer on call wants two steps, logging and timing, around those calls everywhere.

Anthropic SDK middleware does this: code that runs before the HTTP client sends a request and after it receives the response. Each language needs two pieces of syntax, one to forward the request to the next handler and one to register several middleware at client creation.

- Go SDK: forward with `next(req)`, register with `option.WithMiddleware(first, second)`.
- PHP SDK: forward with `$next($request)`, register with `'middleware' => [$first, $second]`.
- Rust SDK: forward with `next.run(request)`, register with `.middleware(first).middleware(second)`.

Go passes both in one option, PHP passes an array, and Rust chains one call per middleware. In all three, `first` wraps `second`.